# Code review: a support bot built on the Claude Agent SDK (TypeScript)

The pull request adds a customer support bot that answers questions in a web chat window. Its call to `query()` reads:

```typescript
import { query } from "@anthropic-ai/claude-agent-sdk";

const messages = [];

for await (const message of query({
  prompt: "How do I change my delivery address?",
  options: {
    systemPrompt: {
      type: "preset",
      preset: "claude_code"
    },
    settingSources: ["project"]
  }
})) {
  messages.push(message);
}
```

**Comment 1, identity.** The `claude_code` preset is the prompt of the Claude Code CLI, and this bot shouldn't present itself as Claude Code. Like a data-analysis assistant or any other domain-specific agent, a support bot needs a custom system prompt that gives it a name, a scope and a persona.

**Comment 2, surface.** Customers read these answers in a chat UI, and nobody reads them in a terminal. That counts as a different surface from Claude Code's, as do structured-output consumers and non-coding automation. The prompt should describe how replies are rendered and reviewed in our chat window.

**Comment 3, what the change costs.** Please replace the preset object with a custom prompt string, and plan for the consequence. With a custom string the SDK sends only our text. The preset's tool guidance and safety instructions will be gone, so we have to write whichever of them this bot still needs.

**Comment 4, keep the last option.** `settingSources: ["project"]` can stay if we want the project's CLAUDE.md, the file that gives Claude persistent project context and instructions. The SDK injects that content into the conversation without touching the system prompt, so it keeps working after the preset is swapped for our own text.